**Shutting down an environment work item**

When a work item belonging to a Claude API environment has to be halted, the beta reference provides a request that begins its shutdown, which can be either graceful or forced. The caller identifies the item with an `environment_id` and a `work_id` in the path. This operation is named Stop Work and is sent as `POST /v1/environments/{environment_id}/work/{work_id}/stop`.